Running a two-person startup, Rashid has to choose which Claude powers the autonomous helper in his Claude Code plugin. He doesn't know whether to pick one explicitly or follow the parent.

The choice goes in the required `model` field of the agent's YAML frontmatter. The agent-development skill (version 0.1.0) in Anthropic's plugin-dev toolkit, in the repository anthropics/claude-plugins-official, lists four options without version numbers. `inherit` uses the same model as the parent. `sonnet` selects Claude Sonnet, which the skill labels balanced. `opus` selects Claude Opus, labeled most capable and expensive. `haiku` selects Claude Haiku, labeled fast and cheap.

The skill recommends `inherit` unless the agent needs specific model capabilities. Rashid's helper has no such need, so he writes:

```yaml
model: inherit
```